**Why did my tool-using agent's last call cost so many input tokens when the answer was short?**

With regular tool calling, whatever your tools return is sent back to the model and stays in its context window. The Claude Cookbook guide on Programmatic Tool Calling (PTC), published November 24, 2025, measured this with a baseline agent on `claude-sonnet-4-6` and a mock team expense API. Its final response alone used 52,533 input tokens and 992 output tokens, 53,525 in total. The input was that large because raw expense records, with receipt URLs, approval chains and merchant details, had passed into context. PTC lets Claude write code that calls tools in the Code Execution environment and removes irrelevant data before it reaches the model.